Restricting an agent's searches by domain, or localizing them to a user's area, is possible in Claude Managed Agents as well as in the Messages API, but the settings live in a different place. A Messages API request carries them on the web search tool in `tools`. In Managed Agents, a developer puts `user_location` and one domain list, `allowed_domains` or `blocked_domains`, on the agent toolset's `web_search` entry.